The cold-start-interview skill of Anthropic's privacy-legal plugin asks for existing material before its structured questions about data processing agreements (DPAs): a DPA template, a negotiation playbook, or a fallback-positions memo. If the user supplies one, Claude is instructed to read it, extract the positions, confirm what it found, and skip the matching detailed questions. If no DPA playbook was uploaded, the skill offers at the end of the DPA section to write the captured positions up as a standalone, team-facing playbook that can be circulated or handed to a new privacy hire.